**Reading and changing an organization-wide setting without an ID**

Daniel is building an internal admin dashboard that shows every configuration screen of his company's Anthropic organization. One panel stumps him: he keeps looking for an ID to pass in, as he did for workspaces and users, and can't find one.

The panel covers the organization's compliance settings, and reading them needs no ID. In the Anthropic TypeScript SDK, `client.organization.complianceSettings.retrieve()` takes no arguments at all and sends GET /v1/organizations/compliance_settings. To change the settings, he calls `client.organization.complianceSettings.update({ ...params })`, which sends POST /v1/organizations/compliance_settings with a params object as its only argument. Both methods return `OrganizationComplianceSettings`, so one display component can render the result of either call.

```ts
// client is the Anthropic SDK client; params holds the changes to send
const before = await client.organization.complianceSettings.retrieve();
const after = await client.organization.complianceSettings.update({ ...params });
```